A finance manager reviewing her organization's Claude usage learned that an interactive page built by the sales team calls Claude by itself. Staff said that it used to show a permission prompt and no longer does.

Such a page is a live artifact, and the prompt went away on purpose. Claude Desktop v19.56994.1 (2026-12-22) changed live artifacts in third-party (3P) deployments so that a page no longer asks before it first uses Claude. The page's requests count toward the organization's usage. The app still limits how many requests a page sends.

If that limit is enough for her, nothing needs to change. If the organization wants these pages to make no requests at all, an administrator sets `artifactsClaudeEnabled` to `false`, which stops artifacts from using Claude.